**I added the Agent Proxy CAs to the system bundle on my self-hosted runner. Is that enough, or do environment variables matter too?**

They matter. Behind the self-hosted Agent Proxy (public beta), programs other than git, Claude Code among them, need three variables:

- `NODE_EXTRA_CA_CERTS` points to a file holding the proxy's certificate authority (CA) certificates.
- `SSL_CERT_FILE` and `REQUESTS_CA_BUNDLE` both point to the complete system CA bundle, with the proxy's CAs included.

Note the difference: the first takes a file with the proxy's CAs, while the other two take the whole bundle.

Git has its own exception. When the runner sets `GIT_SSL_CAINFO` or `http.sslCAInfo`, add the proxy's interception CA to whichever file that setting names.